Code Quality, a group in the Python MCP checklist of Anthropic's mcp-builder skill, covers several Python conventions. The server file must include proper imports, Pydantic imports among them. Type hints must be used throughout the code. Constants must be defined at module level and named in UPPER_CASE. The guide's key imports for a server are:

```python
from mcp.server.fastmcp import FastMCP
from pydantic import BaseModel, Field, field_validator, ConfigDict
from typing import Optional, List, Dict, Any
from enum import Enum
import httpx
```